A program manager at a pharmaceutical company has the CEO's backing for an AI initiative and wonders whose support he still needs.

Anthropic's Enterprise AI Transformation Guide for Life Sciences says stakeholder alignment means securing support from several groups, among others:

- Executive leadership (CEO, CFO, COO) controls resources and sets strategic priorities.
- Scientific leadership (CSO, VP of R&D, Head of Computational Biology) understands research realities and influences scientific teams.
- Clinical and regulatory leadership (VP of Clinical Operations, Head of Regulatory Affairs, Head of Clinical Data Management) owns the path to submission.
- IT leadership (CIO, CISO) manages technical infrastructure and security.
- Compliance and quality teams ensure Good Practice (GxP) and regulatory adherence.

By that list, the CEO is one member of one group. The manager still has to win over the people who steer research, submissions, infrastructure and quality.